Taplio's tools, offered as a plugin on the Claude marketplace, give Claude five kinds of LinkedIn work, according to Taplio's listing. Claude researches posts that are performing in the user's niche. It writes drafts that sound like the user, drawing on their profile and preferences. It attaches the user's images or video, queues posts for the user's best times, and reads analytics back as plain answers rather than presenting another dashboard to decode.